**How do I get TodoWrite instead of the Task tools?**

*My Python Agent SDK progress UI was written around `TodoWrite`, but Claude is now calling `TaskCreate` and friends. Can I have the single to-do tool?*

Set the environment variable `CLAUDE_CODE_ENABLE_TASKS=0`. Where task tracking is available, Claude Code normally supplies four tools: `TaskCreate`, `TaskGet`, `TaskUpdate`, and `TaskList`. With that variable set to `0`, it supplies `TodoWrite` in their place.

The variable chooses between the two sets wherever the tools are available. In Claude Code v2.1.268 and later, they are available by default only on Claude Opus 4.7, Claude Sonnet 4.6, Claude Haiku 4.5, and earlier models, so on any other model you also need to opt in.